An architect at a furniture retailer is drawing a diagram for a design review. A colleague asks how a hosted shopping assistant's request for a product gets from Anthropic's platform to the retailer's own systems.

The storefront-mcp-server in the anthropics/commerce-agents repository lays out the path in four stages:

```
hosted agent  ──MCP (streamable HTTP)──►  storefront_mcp_server.py  ──►  StorefrontBackend  ──►  your systems
```

The hosted agent, which runs on the Managed Agents API (beta), makes its tool call over MCP using the streamable HTTP transport. The script `storefront_mcp_server.py` receives the call and passes the work to a `StorefrontBackend`, which in turn reaches the retailer's systems. The agent sees what the server returns on each call and nothing else. On the diagram, then, the server and its backend sit between the hosted agent and the retailer's data.